Dariela runs a commercial window-cleaning company. She wants new prospects, and she also has a pile of existing leads she can't sort out. Two skills in Anthropic's Small Business plugin cover this, and the plugin's connector map, which its `smb-router` skill consults before recommending anything, lists what each one needs.

A connector is a link between Claude and an outside tool. For `lead-finder`, the connected path requires Apollo or Clay, and HubSpot is optional. With neither connected, it falls back to web research plus a customer CSV, so Dariela can export her client list and start there.

For `lead-triage`, the required connector is HubSpot, while Apollo, Calendar, Clay, and Gmail or Microsoft 365 are optional extras. Without HubSpot, she pastes or uploads her lead list. "Required" applies only to the connected path; the fallback is always available.